Fixing one production bug takes Rafael, an engineer at a car rental firm, through four windows: Sentry for the error, Jira for the ticket, an internal pricing API, and Slack to announce the fix. He wonders whether Claude Code can be connected to only one outside system.

It can connect to several. The MCP (Model Context Protocol) client in Claude Code connects to multiple MCP servers, each reaching its own service. Rafael can combine servers that match his process:

- a Sentry server to fetch production error details
- a Jira server to read ticket requirements
- a Slack server to notify the team when work is complete
- custom servers for internal tools and APIs, such as the pricing API

He registers each with `claude mcp add [server-name] [command-to-start-server]`. Claude can then work with the tools and services his team already uses.